# Questions and answers: shells and scrolling in the Claude Code terminal

**Which shell runs a command I type after `!`?**
The `defaultShell` setting decides. Commands entered with the `!` prefix in the input box are run directly by Claude Code and added to the session, in Bash with `"bash"` or in PowerShell with `"powershell"`. Bash is the default, except on Windows when Bash isn't available, where the default becomes `"powershell"`.

**I set `"defaultShell": "powershell"`, so why do my commands still run in Bash?**
The PowerShell tool is probably off. That value works only while the tool is on, and Claude Code falls back to Bash otherwise. Set `CLAUDE_CODE_USE_POWERSHELL_TOOL=1` to enable the tool.

**What if I choose `"bash"` on a machine without it?**
Claude Code uses PowerShell when Bash isn't installed.

**How do I stop the view from jumping while I read earlier output?**
In fullscreen rendering, the conversation follows new output to the bottom because the Boolean `autoScrollEnabled` defaults to `true`. Change it to `false` and you remain where you scrolled while Claude keeps working. With fullscreen rendering on, the **Auto-scroll** row in `/config` makes the same change and saves it to user settings.

**Do permission prompts disappear when auto-scroll is off?**
No. They still appear below the transcript.

**Which files accept these two keys?**
User, project, local, and managed settings all do. For example, in `.claude/settings.local.json`:

```json
{
  "defaultShell": "powershell",
  "autoScrollEnabled": false
}
```